**A timeout that was set but never fires in PHP**

Suppose a PHP script puts `'timeout'` into `requestOptions:` and slow Claude API requests still keep waiting. That outcome is expected: the Claude API PHP SDK leaves this option unenforced, and on its own it does nothing. The limit has to be placed on the HTTP client instead. Build a `GuzzleHttp\Client` with the number of seconds to allow, then give it to the SDK under the `'transporter'` key.

```php
use Anthropic\Client;
use GuzzleHttp\Client as GuzzleClient;

$http = new GuzzleClient(['timeout' => 5.0]);
$client = new Client(requestOptions: ['transporter' => $http, 'maxRetries' => 2]);
```